**Design Note: Scope, Sources and Handoffs in a Claude Insurance Chatbot**

A customer support agent on the Claude API faces questions that its builders cannot all list in advance. Its prompt has to supply enough context and direction for appropriate answers while keeping the flexibility to cope with varied inquiries. This note records three task benchmarks, taken from Anthropic's suggested criteria, that our car insurance design uses to observe how Claude handles the edges of its job.

**Staying in scope.** Topic adherence measures how well Claude keeps to its subject. We count a response as on topic if it relates directly to car insurance or to the particular query the customer asked, and we want 95 percent of responses to qualify.

**Pointing to sources.** Citation provision relevance tracks how often Claude offers links or sources and how relevant they are. The denominator matters here. The 80 percent target applies to interactions in which additional information could help the customer, and it does not apply to every chat.

**Handing off.** Escalation efficiency measures whether Claude notices that a query calls for human intervention and escalates appropriately. We compare the conversations that were correctly escalated with those that should have been and were not. The target accuracy is 95 percent or higher.

**Latency option.** If the agent moves to Claude Haiku 5.5 for speed, we will run it at `low` effort, where that model is fastest. That effort level suits chat and short tool tasks. We will measure the same three benchmarks again after such a change.